Customer readiness sets the timing for one item in the Enterprise Frontier Safeguards (EFS) flow where customers apply to Anthropic. Take two applicants at the same platform on Claude Platform, both with user profiles and both sent "Apply from a vendor's link". One replies that the user profile for their internal use is linked already, so the platform has no link to generate. The other hasn't linked it, and once they're ready the platform creates an enrollment link.